Leila runs support for a furniture retailer. Her bot fetches the right assembly manual for each question but makes poor use of it, and a colleague suggests retraining a model on all the manuals.

Prompt engineering, which means improving the instructions and content sent to Claude, fits her problem better than fine-tuning, which means training the model further. The Claude Cookbook guide "Retrieval augmented generation" of July 2, 2024 recorded two advantages. First, prompt engineering is more effective at helping a model understand and use external content such as retrieved documents. Second, it preserves the model's general knowledge, while fine-tuning risks catastrophic forgetting, the loss of those general capabilities.

Since Leila's difficulty is how the retrieved manual gets used, she should keep the retrieval step and rework the prompt that presents each manual to Claude.